**Cheat sheet request: which Compliance API endpoints page with which parameters? And how do I page through files?**

There are two schemes, chosen by endpoint family.

- **Cursors:** activities, chats, and chat messages. Responses return `first_id` and `last_id`, and you send them back as `before_id` and `after_id`.
- **Page tokens:** organizations, projects, project attachments, users, roles, role permissions, groups, group members, local and remote sessions, and session messages. Responses return `next_page`, and you send it back as `page`.

Files belong to neither list. They don't paginate at all, because each file is retrieved individually by its ID. Note that project attachments do paginate, using page tokens.